**/schedule in Claude Cowork**

Typing `/schedule` in the Claude Cowork prompt sets a task to run on a schedule; opening Scheduled in the Cowork sidebar is the other way in. This example automates a weekly ad recap using the Marketing plugin's `/performance-report` skill:

```
/schedule Every Monday at 8am, run /performance-report against the connected ad platforms for this campaign, refresh the artifact, write the recap deck to the performance folder, and post the top-three digest to #paid-media.
```

Each run pulls fresh data.